Some client review prep documents from Anthropic's `/pre-meeting` skill say nothing at all about research: there is no research block, no note that it is missing, and no action item to find, source or add it. Any topic named by the advisor still shows up, as a talking point built from the household's own sources. The Claude for Financial Advisors pre-meeting template requires this treatment whenever the research platform, which it calls source 9, was not read.